A data-analysis product runs agents on a self-hosted Claude Managed Agents server, with sandboxes whose network rules shut off outbound traffic. The developer is puzzled to see an agent quote a public web page that the sandbox could never have reached.

The page arrived through the web tools, `web_search` and `web_fetch`, which run outside the sandboxes. The inference provider runs each search and fetch, so a sandbox's network rules don't apply to them. Tightening those rules further won't change what the web tools can read. The controls that do apply are each agent's own web search and web fetch restrictions, plus the server-wide settings `web_tools.allowed_domains` and `web_tools.blocked_domains`, of which only one can be used at a time.